video-get-started is a component of the Windsor.ai for YouTube & Video plugin for Claude. Its job is to set up the plugin and get the user to a first answer. The steps it covers include signing in to the Windsor.ai video MCP server and either connecting a YouTube channel or following public YouTube channels.